**Stopping or narrowing an MCP server's mid-call questions**

To keep an MCP server from asking mid-call questions (elicitations), or to advertise only one kind, make the choice when you connect with the experimental MCP Inspector client `mcpdo`. By default it advertises form mode and URL mode together. The connect-time flag that changes this is `--elicit`: `off` prevents questions entirely, `form` or `url` advertises a single mode, and `both` states the default explicitly.

```bash
mcpdo connect my-server --elicit form
```